**Is there a plain gray theme somewhere in Anthropic's skills repo?**

Yes. It is called Modern Minimalist, and it is one of the themes in the theme-factory skill of the anthropics/skills repository on GitHub. Skills are folders of instructions, scripts and resources that Claude loads dynamically for specialized tasks. The theme is defined in `skills/theme-factory/themes/modern-minimalist.md`, which describes it this way: "A clean and contemporary theme with a sophisticated grayscale palette for maximum versatility." By the file's own account, then, the look is clean and contemporary, the palette is grayscale, and versatility is the aim.